**I'm modelling spend limits in our database. Which fields does each record have?**

Every item in the `data` array from the Claude API's beta endpoint `GET /v1/organizations/spend_limits` (header `anthropic-beta: spend-limit-reads-2026-09-26`) carries ten fields:

- `type`: always `spend_limit`
- `id`: a unique tagged ID, `spl_...`
- `amount`: the cap as a string, or null
- `auto_raise`: the automatic raise on the limit, or null
- `currency`: the billing currency code
- `is_enabled`: a read-only boolean
- `period`: the window the limit resets over
- `scope`: what the limit applies to
- `created_at`: RFC 3339 datetime of creation
- `updated_at`: RFC 3339 datetime of the last modification

Make `amount` and `auto_raise` nullable. For Claude Console organizations, listing is in an early access preview requested through the Anthropic account team.